A solo developer building a scheduling app with an AI coding assistant now ships thousands of lines a day. She worries that the structure of her project will fall apart at that pace, and she wants to hear from someone who has worked at similar volume.

A Code with Claude session page on claude.com describes a talk on this problem. The speaker is the founder behind Elisa, a project that won a Claude Code hackathon. According to the page, the talk is about keeping Claude Code architecturally coherent at about 10,000 lines of code per day, written there as "~10k lines/day". It covers CLAUDE.md files at every directory level, a staleness table for documentation, and a one-evening backend rewrite. She can find the session at https://claude.com/code-with-claude/session/sf-ext-coherence-at-claude-code-speed.